Claude for Law School Clinics, a plugin in Anthropic's anthropics/claude-for-legal repository, states its design principle in two sentences: "It accelerates the non-educational parts. It preserves the analytical work." According to the README, the plugin reduces the time cost of everything around the lawyering. The intended effect is that the same professor and students serve meaningfully more clients, and that students put more of their time into analysis and strategy.